**Client-side fallback: when it replaces the server-side option**

Client-side fallback puts the retry of a refused Claude request in the SDK. It is the choice over server-side fallback (the beta in which the Messages API does the retry within one call) in two cases: the developer wants the SDK to retry, or server-side fallback isn't available for the model or platform in use. A third case fits neither. When the app's own logic determines which model comes next, the approach is retrying the refused request on another model.